Claude Tag can chart a metric on demand, which suits a Slack thread that is debating something a number would settle. The request goes in the channel where the metrics get discussed:

```text
@Claude show signup growth by week for the last quarter, and explain the two dips people were debating above.
```

The result is a chart with a short answer in the thread. Charting warehouse metrics requires the channel to have a data warehouse connection, such as BigQuery or Snowflake.